When full sets no longer take much effort, an exercise isn't working, or a setback occurs, a routine needs to change. Describing the change in a follow-up prompt is enough for Claude to revise it, whether by adding resistance, harder variations or new exercises, by replacing a movement, or by scaling back. A user can add a limit such as keeping it appropriate for continuing knee rehab. For pain management or injury recovery, a doctor or physical therapist should review the routine first.